**Q: I heard the private-equity plugin in Claude for Financial Services is still useful after a deal closes. Is that so?**

It is. The private-equity plugin in Anthropic's Claude for Financial Services repository runs from sourcing through portfolio operations, and three of its skills address portfolio work. With `/portfolio`, the portfolio-monitoring skill tracks portfolio company KPIs and variances. With `/value-creation`, the value-creation-plan skill covers post-close 100-day plans and EBITDA bridges. With `/ai-readiness`, the ai-readiness skill assesses a portfolio company's AI readiness. The first two commands are shorter than their skill names, while `/ai-readiness` matches its skill name exactly.